The transcript in the Claude Console's session viewer presents a Claude Managed Agents (beta) session as a conversation grouped by model request. It includes thinking, tool calls together with their inputs and results, and message text as it streams. You can filter the events in the transcript, and you can copy them or download them in JSON form.